Working without constant user input is something an always-on agent should be able to do, and Anthropic says it has already tackled a version of that problem. In its solution, classifiers examine higher-risk actions and stop those they flag as dangerous, which lets Claude look for a safer route. The most important decisions still require a user's review, as "Building always-on agents" points out. The feature is Claude Code's auto mode.